So that what CAISey, CAIS's assistant, cites travels with its onboarding example answer, Claude is instructed to leave the bracketed numbers in the text and list the citations beneath it. Each number gets its citation a single time, and the entries come from the `citations` list of that same answer. Every entry follows the pattern `[1] [CAIS citation <citation_id>: <file_name>, page <pages>]`. Anthropic's Claude for Financial Advisors plugin defines this pattern under "Reading an answer" in `ask-caisey.md`.